Accessibility decides where a patent citation points in an asset-comps analysis: Claude links to Google Patents using the form `https://patents.google.com/patent/<publication number>`. If the official text is required, a link to the USPTO may be used in its place. This choice of Google Patents first and USPTO as the alternative is one of the URL best practices in the asset-comps writing style guide, `04-writing-style.md`, in Anthropic's GitHub repository anthropics/life-sciences.